Two friends have a notebook full of product ideas and a coding agent that could prototype nearly any of them, and they can't decide where the hard part now lies. Anthropic's guide "The Founder's Playbook: Building an AI-Native Startup" gives a direct answer in its chapter "Same job, new rules": "The bottlenecks are no longer what you can build, but what you choose to build." The reasoning behind it is that AI has shortened the work of building. The guide says validation that took months now takes afternoons and that a prototype needs a clear problem and a few focused sessions with a coding agent. On Anthropic's view, the friends' real constraint is picking which idea to pursue.